An invoice-parsing product has an integration test that removes an agent session and then asserts, ten seconds later, that its disk is gone. The test fails every time.

Cleanup in self-hosted Claude Managed Agents on Kubernetes takes minutes. The dispatcher, which gives each session its sandbox pod, also deletes the session's `/workspace` volume, and the usual delay depends on what happened:

| Event | Usual time to deletion |
| --- | --- |
| Session archived | Within about 5 minutes |
| Session ended by an error | Within about 5 minutes |
| Session deleted | Within 20 minutes |

To free one session's volume, archive the session after its turn ends, and have the test allow for these delays. The dispatcher frees no volumes while it can't reach the server or while the server refuses its environment key, so check both when nothing gets cleaned up. With a `Retain` reclaim policy, the disk outlasts any deletion.